**Q: I run onboarding for our engineering team. Should new hires actually read the CLAUDE.md? Also, our branches follow pretty different patterns, so does one version cover everything?**

New hires should read it. Anthropic's article "How to scale agentic coding across your engineering organization" recommends putting a review of the project's CLAUDE.md file, which documents repository conventions and project-specific behaviors, on the developer onboarding checklist. The aim is for new team members to understand both the codebase and how to use Claude Code within that context.

On branches, the advice is conditional. For projects whose patterns differ significantly across branches, the article suggests maintaining branch-specific CLAUDE.md content that reflects each context.